**Use DPoP toggle (MCP Inspector TUI)**

**Use DPoP** is a toggle on the Auth tab of the MCP Inspector TUI, the Inspector's terminal interface, flipped by pressing `x`. It sender-constrains the selected server's tokens with DPoP, the mechanism specified in RFC 9449. Three rules govern it:

- Its initial value comes from the `oauth.dpop` setting of the server's entry.
- A change takes effect on the next connect.
- A change lasts for the current session only, because the catalog (the file that lists your servers) isn't written.